A claude.ai user who wants QuickDesign images or videos has three options for now: wait for Phase 2 of the MCP rollout, switch to a Claude Code session if they have Claude Code, or install the command-line tool with `npm install -g @quickdesign/cli` followed by `quickdesign init` and run it locally. Before presenting these, Claude is to confirm what the user wants and say that generation is currently CLI-only. This procedure comes from the quickdesign skill's MCP reference.